**`multiagent` in the returned agent object (Amazon Bedrock)**

`multiagent`, in the agent object that Claude Managed Agents on Amazon Bedrock (beta) returns, is the multiagent orchestration configuration. It is null when the agent is single-threaded. Otherwise it has the type `coordinator`, and its `agents` roster lists the agents that the coordinator may spawn as session threads, each resolved to a specific version.

```json
{
  "multiagent": {
    "type": "coordinator",
    "agents": [
      {"type": "agent", "id": "<agent ID>", "version": 1}
    ]
  }
}
```